**Is there a common pattern for how teams actually end up adopting Claude Cowork, or does every company do it differently?**

Anthropic's guide "Deploying Claude across your organization" reports one shared pattern. Across very different companies, and across teams at Anthropic itself, the guide says the arc had four stages. First, the team connected Claude to real work. Second, it got one deliverable back. Third, it encoded what had worked as a skill, which captures the successful approach so that it can be used again. Fourth, it bundled that work and shared it with others. The order starts small: a single finished deliverable comes before any skill is written, and the skill comes before anything is packaged for colleagues.